`user.message` events are closed to search results in Claude's Managed Agents. A `search_result` block is the content type that holds your text along with its source and title, and Managed Agents doesn't accept one inside a `user.message` event. Tool results are the only way for such blocks to enter a Managed Agents session, for example through a `user.custom_tool_result` event. The Messages API is more permissive on this point, since it also takes `search_result` blocks directly in a user message.